Booking intercompany journal entries is the use that one Claude marketplace listing singles out for linking several QuickBooks Online companies to a single agent. Those companies do not have to share one permission level, because read-only or read-write access is picked for each company on its own. One company could be read-only while another is read-write. The plugin offering this is Meridian Connector for QuickBooks.